To know where data from a Claude Tag Slack thread can be sent, check three settings that an admin controls: each credential's allowed websites, the allowed domains, and the environment's network access level. In an Anthropic-hosted environment, the session sandbox cannot send requests to a host outside what those settings cover, with one further path, which is GitHub through the dedicated GitHub proxy. The three settings are known as the allow layers of Claude Tag's network egress.